Scheduling requests for the top of each minute, in the hope of catching a fresh allowance, rests on a wrong picture of Claude API rate limiting. Capacity is not restored all at once on a clock boundary. It flows back steadily, up to the organization's maximum limit and no further. This continuous replenishment comes from the token bucket algorithm.